At an architecture firm, Ken keeps rendering scripts on a shared Windows file server. He tries to give Claude Code access to that folder as an extra directory by typing its network address, and he gets a refusal message.

Claude Code 2.1.257 changed all three ways of adding a directory, the `--add-dir` flag, the `/add-dir` command and the `additionalDirectories` setting, to refuse network paths. Two kinds are named: UNC shares, the Windows form of network address, and `/net/<host>` automounts. The refusal comes with a message and happens before Claude Code touches the path. On Windows, the way around it is a mapped drive letter. Ken maps the share to a drive letter and then adds the folder through that letter instead of through its network address.